A crossword-hint bot in Python keeps a dictionary of replies that are still being written. Finished replies never leave it, so the bot's cleanup step reports completed hints as abandoned.

The preview pattern for Claude Managed Agents (beta) uses two different dictionary calls with the Python helper `accumulate_managed_agents_event`. A delta reads the entry with `get` and leaves it open. The buffered `agent.message`, the authoritative record, removes the entry with `pop`, so it replaces the preview and closes it.

```python
match event.type:
    case "event_delta":
        preview = accumulate_managed_agents_event(previews.get(event.event_id), event)
        if preview is not None:
            previews[event.event_id] = preview
            text = "".join(block.text for block in preview.content)
    case "agent.message":
        preview = accumulate_managed_agents_event(previews.pop(event.id, None), event)
        text = "".join(block.text for block in preview.content)
```

The `None` default lets `pop` run when no entry exists. Both branches read the text with the same join, and whatever stays in `previews` is still unreconciled.